**Ruby types at the edges of the Claude Managed Agents API**

The `anthropic` gem exposes Claude Managed Agents, a beta feature, under `client.beta`. Its calls accept and return ordinary Ruby values, and knowing which kind appears where prevents several small bugs.

*Symbols going in.* An agent is a stored configuration of model and tools. When `client.beta.agents.create` defines one, the model may be written as a Symbol: `model: :"claude-opus-5-6"`. It sits beside keywords such as `name:`, `mcp_servers:` and `tools:`.

*Symbols coming out.* A session's resources are the things attached to it, and each listed entry reports its `type`. A memory store entry has the type `:memory_store` and carries no `id`, so compare with that Symbol before reading `entry.id`.

*A Pathname for uploads.* A local file goes to `client.beta.files.upload` as a `Pathname`, which needs `require "pathname"`. The returned object's `id` is what a file resource later takes as `file_id`.

*A readable object for downloads.* `client.beta.files.download` returns content whose data comes out through `.read`, and `File.binwrite` then stores it on disk.

*A block for paged results.* A session's event list is paginated. `auto_paging_each` walks the pages and hands the block one event at a time.

```ruby
require "anthropic"
require "pathname"

client = Anthropic::Client.new
file = client.beta.files.upload(file: Pathname("data.csv"))

# session is an existing session; session_file_id names one of its files
client.beta.sessions.resources.list(session.id).data.each do |entry|
  puts entry.id unless entry.type == :memory_store
end

File.binwrite("output.txt", client.beta.files.download(session_file_id).read)

client.beta.sessions.events.list(session.id).auto_paging_each do |event|
  puts "#{event.type}: #{event.id}"
end
```